Data scientists, single-cell genomics researchers, computational biologists, and bioinformaticians who handle single-cell RNA-seq data are the intended audience of a Claude skill for quality control. A computational biologist who needs to find and remove low-quality cells, for example, is the kind of user it was designed for. That skill is called single-cell-rna-qc, and it is available in Claude Code and Claude.ai.